Credentials, personally identifiable information and similar sensitive details about an end user have no place in a link that a Model Context Protocol (MCP) server passes to a client for the user to open. Keeping them out is mandatory for the server: the 2026-07-28 specification words the prohibition as MUST NOT. The rule is part of safe URL handling and applies to the URL sent in a URL mode elicitation request, the request type that points users to an external address.